**Support ticket: a contractor role could still regenerate a webhook signing secret**

*Reported.* An administrator on Claude Platform on AWS gave a contractor role a broad allow on the `aws-external-anthropic` IAM namespace and added a deny on `Create*`, `Update*` and `Delete*`. The role was meant to view webhooks without changing them. It was nevertheless authorized for `POST /v1/webhooks/{id}/regenerate_signing_secret`.

*Diagnosis.* Webhooks have six IAM actions, and no archive action is among them:

| Route | Action | Matched by the deny? |
| --- | --- | --- |
| `GET /v1/webhooks` | `ListWebhooks` | No |
| `GET /v1/webhooks/{id}` | `GetWebhook` | No |
| `POST /v1/webhooks` | `CreateWebhook` | Yes |
| `POST /v1/webhooks/{id}` | `UpdateWebhook` | Yes |
| `DELETE /v1/webhooks/{id}` | `DeleteWebhook` | Yes |
| `POST /v1/webhooks/{id}/regenerate_signing_secret` | `RotateWebhookSecret` | No |

The first two rows are reads, so leaving them open was intended. The last row is a write whose action name begins with `Rotate`, which none of the three patterns matches.

*Resolution.* Closing every write route under `/v1/webhooks` takes a deny on four named actions: `RotateWebhookSecret`, `DeleteWebhook`, `UpdateWebhook` and `CreateWebhook`.

*Follow-up question from the administrator.* Could the contractor have read an existing secret through `GetWebhook`? No. Webhook signing secrets are write-only, and `GetWebhook` returns webhook metadata without the secret.

*Related check.* One more write-capable action slips past verb wildcards in the same way. `ProcessEnvironmentWork`, which authorizes processing of environment work items, is matched by none of `Create*`, `Update*`, `Delete*` or `Archive*`. The contractor role's broad allow covered it too, so it was added to the deny by name.